**Q: Quick way to see whether a Windows machine's srt install has loopback open?**

Run the status command:

```powershell
srt-win status
```

In Anthropic Sandbox Runtime (srt) on Windows (alpha), the loopback mode decides whether sandboxed commands can reach services on `localhost`, and it is fixed for the whole machine at install time. `srt-win status` reports the mode as `wfp.allow_loopback`, and adds a `loopback_notice` when loopback is open. Two other places mention it: the fence probe and the dependency check both say so in their warnings, under the identifier `WINDOWS_ALLOW_LOOPBACK_EFFECT`.